**Q: What's the standard file layout for a Claude Code plugin?**

Most Claude Code plugins start with these locations, all relative to the plugin root (the plugin's own directory):

| Location | What it holds |
| :- | :- |
| `.claude-plugin/plugin.json` | The manifest, which names the plugin |
| `skills/` | One `<name>/SKILL.md` directory for each skill |
| `commands/` | Flat Markdown files, the older form of skills |
| `agents/` | One Markdown file for each subagent |
| `hooks/hooks.json` | Hook configuration |
| `.mcp.json` | MCP server definitions |

These are the common starting points, and the full layout includes further locations. Create only the ones your plugin uses, and choose `skills/` over `commands/` for a new plugin. Keep components out of `.claude-plugin/`: only `plugin.json` belongs there, and components saved in that folder don't load.